An events agency wants Claude to call Google APIs as its scheduling coordinator. The developer stored a Google service account key, and the calls run under the service account's identity.

That is the default for a `gcp_service_account_key` credential, the Claude Tag Bundle credential type in which Claude Tag obtains a Google access token for Claude's request. In the Claude Tag API (beta, Claude Enterprise organizations only), the optional `subject` field changes the identity. It holds the email address of the Google Workspace user to act as, and it sits in `auth` beside `key` and `scope`. If `subject` is absent, Claude acts as the service account.

One prerequisite lies on Google's side. The service account must have domain-wide delegation before `subject` can be used, and a Google Workspace administrator grants it. The developer asks for that grant, then sets `subject` to the coordinator's address.